Thinking summaries, which the Claude API returns with `display: "summarized"` in place of the raw reasoning, differ by model in timing and in detail. Depending on the model, a summary streams while Claude thinks or arrives after the reasoning ends; Claude Opus 5.6 and Claude Sonnet 5.6 deliver each block's summary after that block's reasoning ends. On Claude Opus 4.6, Claude Sonnet 4.6, Claude Opus 4.5 and Claude Haiku 4.5, the first few lines are more detailed than the rest.